Claude 3.5 Sonnet, the judge in the recorded end-to-end evaluation of the Claude Cookbook guide "Retrieval augmented generation" (July 2, 2024), failed answers that missed the key point of the reference Correct Answer, even when nothing they stated was wrong. In one case the Generated Answer named resource efficiency and speed as benefits of prompting. The Correct Answer centered on domain adaptation, meaning adapting a model to a new domain through context in the prompt without retraining. Because that point was absent, the verdict was `<is_correct>false</is_correct>`.